**Q: New here! My team lives in spreadsheets and presentations. Can Claude Opus 5 handle real workbooks with formulas, and will the slides match our company look?**

It handles both kinds of file. Claude Opus 5 generates complex, multisheet spreadsheets with non-trivial formulas, and it can work with such spreadsheets as well as create them. It also produces well-structured slide decks.

Matching your company look depends on what you tell it. Prompt Claude Opus 5 with any specific styles or templates it needs to follow. If your decks use a fixed slide order, or your workbooks follow a standard sheet layout, include that in the prompt along with the task itself.